`CreateInference` authorizes `POST /v1/messages` on Claude Platform on AWS, and `CreateBatchInference` authorizes `POST /v1/messages/batches`. IAM treats them as two independent actions, so a deny on either one leaves the other unblocked. A policy meant to prevent all model calls has to deny the pair, as this statement does for one workspace:

```json
{
  "Effect": "Deny",
  "Action": [
    "aws-external-anthropic:CreateInference",
    "aws-external-anthropic:CreateBatchInference"
  ],
  "Resource": "arn:aws:aws-external-anthropic:us-west-2:123456789012:workspace/wrkspc_01AbCdEf23GhIj"
}
```